Every reminder that a prospect has gone silent leaves Lena, a freelance event planner, with another email to compose. She puts it off, then sends something bland.

For quiet deals, the crm-autopilot skill in Anthropic's small-business plugin tells Claude to draft the next touch rather than just flag the deal. As the skill puts it: "A flag creates work. A draft removes it." This happens in standing mode, its scheduled CRM sweep.

Each draft is grounded in the last exchange, what was promised and what was left open. The skill says that "Following up on our conversation" is generic and converts poorly, whereas "You were going to check with Priya on the changeover timing — any word?" is a real message. Claude reads the shared voice profile so that drafts sound like the owner, and every draft waits for Lena's approval before it is sent.